# Choosing an import route in Claude Desktop on 3P

The **Import from Claude** wizard in Claude Desktop on third-party (3P) is available once an administrator sets `claudeAiImport` with `enabled` set to `true`. The route to take depends on where your history lives.

**Your chats and projects are on claude.ai.** Step 1, **Chats**, accepts them in two ways. The recommended one is to sign in to claude.ai from inside the wizard. The other is to download an export yourself and hand the wizard the file.

**You prefer a file, or signing in isn't open to you.** Members of organizations with customer-managed encryption keys can't use the sign-in route, although some of those organizations can still export. On claude.ai, open **Settings > Privacy > Export data** and click **Export**. If that page is absent, a workspace owner has to enable member data export. In the wizard, click **Choose file…** and pick the `.zip`. An export split across multiple `.zip` files needs all of them downloaded and selected together. The file option is off when an administrator has set `allowedOrganizationUuids`.

**You want only sessions already on this computer.** Click **Skip this step** in place of **Continue** on step 1, which leaves claude.ai chats and projects out. Local import is also turned off when `allowedOrganizationUuids` is set.

**Your work is on another device.** Adding a copied folder in step 2 brings only sessions, their output files, and project names. A copy of just the other device's application-data directory leaves its Code sessions behind. When you need Code sessions, attached files, memory, project files, and the rest of your data, export your data on that device instead.